The data retention requirement for Claude Opus 5.6 is a condition to meet when you migrate Messages API code to that model. It concerns two groups: those who have ZDR (zero data retention) and those who use a cloud platform. The starting model makes no difference, so the step applies equally from Claude Opus 5.5, an older Opus model, or Claude Sonnet 5 or later.